**Where does the OAuth client secret go for workload authorization grants on self-hosted Claude Managed Agents? I assumed an environment variable, but I can't find one.**

You won't find one, because this setup has no client secret. The agent identity signing key, the key your server uses to sign agent tokens, authenticates the client to the authorization server.

What you can supply is the OAuth client ID. Each entry in `agent_identity.wag.authorization_servers`, the file-only list of OAuth authorization servers asked for an agent's access token, takes an optional `client_id` field with no default. Set it when that authorization server needs a registered client, and leave it out otherwise. Since the signing key does the authenticating, make sure the agent identity settings are configured, which workload authorization grants require anyway.